**"Who was given this role, and when did it gain that permission?"**

Questions phrased in the past tense call for events, and the Claude Compliance API keeps role events in the Activity Feed. Filter the feed on RBAC (role-based access control) activity types, for instance `rbac_role_assigned` for assignments and `rbac_role_permission_added` for permission changes. If the question is instead what the role is granted right now, the endpoint to call is List Compliance Role Permissions.